**What a customers-only organization gives up**

Anthropic can restrict an organization using linked billing (a Claude Platform beta) so that its requests must be billed to customers and never to itself. Batch processing is off the table under that restriction. The failure comes at creation time, as an uncoded `403 permission_error` from the Claude API, so such an organization should plan its workloads without Message Batches.